**Q: My spreadsheet says a low-effort Claude candidate would cost far more than my current medium-effort winner. That seems off. What did I get wrong?**

Check which token profile you used. A candidate's cost is projected from billing texture: the tier's token prices times a measured token profile matched to the candidate's effort. A low-effort candidate needs a profile measured on a low-effort cell.

Borrowing the profile of the incumbent (your current cheapest passing cell) at a different effort overstates the candidate by roughly the effort ratio. One measured case read 2.8× too high when it was based on an incumbent at higher effort. The effort-matched projection reversed the verdict, and the candidate came out cheaper than the incumbent.